**Q: We already pay Anthropic for the Claude Platform. Can the Claude usage in Linear go on that bill?**

It can, if Anthropic bills your Claude Platform organization directly. Linear, the product development system listed in the Claude Marketplace, supports linked billing, which is in beta. An organization that meets the direct-billing condition can be linked in Linear, and Anthropic then bills it for the Claude usage that happens there. Linking covers the Claude usage only. Any subscription that Linear charges is billed separately, and some credits can't be used toward the linked usage.